**Why didn't MCP just swap SSE for a two-way stream?**

*I read the Model Context Protocol proposal on multi round-trip requests. Wouldn't a bidirectional stream have been simpler?*

The authors of SEP-2322 (Multi Round-Trip Requests, created 2026-02-03, status Final) considered that as a replacement for SSE streams and turned it down for three reasons. A bidirectional stream would have complicated the wire protocol, for example by requiring HTTP/2 or HTTP/3. It would have left the problem unsolved for environments that cannot support long-lived connections. It also would not have addressed fault tolerance issues. In the proposal's ephemeral (stateless) workflow, the server instead ends the original request with a response asking for input, and the client sends a new request carrying the answers.